**Western Electric rules**

The Western Electric rules come from a 1956 quality control handbook. In the monitoring loop of Claude Academy's AI-native SDLC playbook, they let the detection script catch a slow drift that may never cross 3σ, where σ is the metric's standard deviation from its mean. The rules flag four of the last five readings above 1σ, or eight readings in a row above the mean. A drift rule counts as 2σ in the playbook's response tiers, so the script invokes Claude read-only to diagnose.